**Which profile fits a typical enterprise rollout**

Suppose a company is deploying Claude Desktop on third-party (3P) and wants Anthropic to be able to diagnose problems and deliver fixes, while employees add their own connectors. That calls for leaving telemetry and auto-updates switched on. Of the three example security profiles (starting sets of configuration keys named Standard, Restricted and Locked down), the one that matches is Standard, the recommendation for most enterprise deployments.